A research assistant is cleaning up after a finished university project. She tries to tear down the infrastructure, and Terraform refuses to remove the store that held her agents' credentials.

This is the default behavior of `anthropic_beta_vault`, the vault resource in the Anthropic Terraform provider (public beta). Its Boolean argument `deletion_protection` controls whether Terraform refuses to destroy or replace the vault, and it defaults to `true`. Replacement is covered as well as destruction because either one deletes the vault.

Removing the vault takes two steps, in order. First she sets the argument to `false` and applies that change:

```terraform
resource "anthropic_beta_vault" "example_beta_vault" {
  display_name        = "Example vault"
  deletion_protection = false
}
```

Once that change has been applied with `terraform apply`, she can destroy or replace the vault.